`initialUserMessage` and `sessionTitle` carry a timing requirement when a Claude Code plugin's SessionStart hook returns them. The first field supplies the opening user message and the second sets the session title. Claude Code ignores both from a plugin that finishes installing after the SessionStart hooks have run. Install such a plugin before the session starts so that the two values are used.